# What a Bedrock guardrail evaluates behind the Claude apps gateway

An administrator attaches an Amazon Bedrock guardrail to the Claude apps gateway by adding a `guardrail` block to a Bedrock upstream in `gateway.yaml` (Claude Code v2.1.281 or later on the gateway server). The guardrail then applies to every inference request sent through that upstream, but not every filter evaluates every part of a request.

Amazon Bedrock applies some filters only to input marked with input tags. The gateway adds no tags by default, so those filters don't run on gateway traffic until the administrator sets `input_tagging` in the `guardrail` block, which requires v2.1.316 or later.

Clients can't send their own Bedrock body fields to such an upstream. When a `/v1/messages` request carrying an `amazon-bedrock-*` field, for example `amazon-bedrock-guardrailConfig`, reaches a Bedrock upstream that has `guardrail` set, the gateway answers 400.

Tagging has limits of its own. No `input_tagging` value stops a developer who deliberately places text where no tag goes. Two groups of content should not be counted on to be evaluated:

* **Untagged content.** This includes messages that the chosen value leaves out, tool definitions, tool call inputs, images and PDFs, among others. The system prompt is also untagged unless the value is `all_messages_and_system`.
* **Tool results.** These carry what Claude's tools return, such as file contents and web pages. In Anthropic's testing, a word filter didn't evaluate them, whether or not tags were present.

Where an AWS account or organization enforces a guardrail, Amazon Bedrock's documentation describes how that guardrail treats input tags.